**The inbox socket of a Claude Code session**

The inbox socket is the endpoint where other sessions on the same machine deliver cross-session messages to a Claude Code session. Claude Code binds one for each session that has cross-session messaging enabled, apart from sessions started in bare mode. On macOS and Linux, including Linux inside WSL 2, it is a Unix domain socket; on native Windows it is a named pipe. Cross-session messaging requires Claude Code v2.1.224 or later on macOS and Linux, and v2.1.234 or later on native Windows.